**Design note: wrapping ClaudeTag workspaces and bundles in a Go admin package**

Our package wraps part of `client.Beta.Organization.ClaudeTag`, a beta namespace in the Anthropic Go SDK (anthropic-sdk-go). The namespace includes `SlackChannels`, `SlackWorkspaces` and `Bundles`, which map to slack_channels, slack_workspaces and bundles under /v1/organizations/claude_tag/. This note covers the last two and explains why they get separate interfaces: their method sets differ.

**Workspaces: read and change only.** `SlackWorkspaces` provides `Get`, `Update` and `List`. It has no `New` or `Delete`, although `SlackChannels` has both, so our workspace interface has no create or remove operation.

```go
ws := client.Beta.Organization.ClaudeTag.SlackWorkspaces

var lp anthropic.BetaOrganizationClaudeTagSlackWorkspaceListParams
page, err := ws.List(ctx, lp) // GET /v1/organizations/claude_tag/slack_workspaces

var up anthropic.BetaOrganizationClaudeTagSlackWorkspaceUpdateParams
w, err := ws.Update(ctx, id, up) // POST /v1/organizations/claude_tag/slack_workspaces/{id}
```

Here `page` is a `*pagination.PageCursor[anthropic.BetaClaudeTagSlackWorkspace]` and `w` is an `*anthropic.BetaClaudeTagSlackWorkspace`. `Get` takes `anthropic.BetaOrganizationClaudeTagSlackWorkspaceGetParams`, sends GET to the `{id}` path and returns the same type as `Update`.

**Bundles: create, read and change.** `Bundles` provides `New`, `Get`, `Update` and `List`, without `Delete`. The collection path /v1/organizations/claude_tag/bundles serves `New` (POST, `anthropic.BetaOrganizationClaudeTagBundleNewParams`) and `List` (GET, `anthropic.BetaOrganizationClaudeTagBundleListParams`). The item path /v1/organizations/claude_tag/bundles/{bundle_id} serves `Get` (GET, `anthropic.BetaOrganizationClaudeTagBundleGetParams`) and `Update` (POST, `anthropic.BetaOrganizationClaudeTagBundleUpdateParams`), and both take a `bundleID` string. `New`, `Get` and `Update` return `*anthropic.BetaClaudeTagBundle`, while `List` returns `*pagination.PageCursor[anthropic.BetaClaudeTagBundle]`.